**Q: I'd like to see a tfcompat finding happen by hand so I can poke at it. How do I reproduce one?**

For `tfcompat` in anthropics/terraform-provider-anthropic, you use two shells. First, go to the workspace for the finding's stage under `-work/new/`, meaning the `new/` folder in the `-work` directory. If the finding names a `parts/` file, it is in `<stage>-parts-new/`. From there, run `tfcompat serve NEW`, where NEW is the checkout being tested. It prints an `export` line.

Open a second shell in that same directory, run the `export` line, and then run one of these:

```sh
terraform validate
terraform plan -refresh=false
```

For a finding from the `destroy` stage, add `-destroy`.